**Telling finishers from starters**

An onboarding coordinator, Gareth, wants to remind new hires who signed up for a Claude course but never opened it. His draft logic marks someone as finished whenever the record is not obviously unfinished.

The Claude API's List Academy Enrollments endpoint (`GET /v1/organizations/academy/enrollments`) reports this in the `status` field of each `BetaAcademyEnrollment`:

- `enrolled` means the member has enrolled.
- `in_progress` means the member has started a lesson.
- A `BetaAcademyEnrollmentCompletedStatus` object means the member has completed the Claude Academy course.
- `withdrawn` means the member has withdrawn from the course.

Gareth's reminders go to the `enrolled` records. His fallback needs reversing, because a status `type` that a client does not recognize should be treated as not completed.

The endpoint requires a Claude Enterprise organization. It is closed to Claude Platform (Claude Console) organizations and to organizations with HIPAA readiness enabled.